Organization webhooks, a beta feature of Claude Platform, gained a pair of storage events on November 23, 2026. Both relate to the daily check that Anthropic runs on a bucket used as customer-owned storage.

```text
external_storage.failed
external_storage.recovered
```

Anthropic sends the first event when the bucket fails the check. It sends the second when that bucket passes the check again.